An agent that formats race results for a running club sometimes declares a job finished while a whole age category is missing. The developer's first instinct is to rewrite the task description and rerun it blind.

Claude Managed Agents (beta) offers evidence first. The session reports errors through `session.error` events, so he checks for those; the **Events** tab of the Inspector, the side panel in the Claude Console's session viewer, lists every raw event on the current thread. Next comes the **Tools** tab, which shows each tool's failures alongside call counts. Tool failures often explain unexpected agent behavior, and selecting a tool lets him jump to a call in the transcript.

For later runs, he adds logging instructions to the system prompt so that the agent summarizes what it did and what it found, for example: "End by listing each category you processed and any you skipped."